`httpx2` is the maintained, API-compatible fork of `httpx`, and it is the HTTP layer of the `anthropic` Python SDK from version 1.x. Because 0.x used `httpx`, a project upgrading to 1.x reviews each module that contains `import httpx` or `from httpx`. The review answers one question: does this module hand `httpx` objects to the SDK? Where it only uses `httpx` to call other services, the code is unrelated and stays as written.